The Claude Platform on AWS is an Anthropic offering that became generally available on May 11, 2026. Anthropic announced it as a new way for AWS customers to access the full set of Claude Platform features while using AWS authentication, AWS billing and commitment retirement. Commitment retirement means that the AWS invoice for the service retires against commitments the customer already holds. The announcement also noted that Claude remained available on Amazon Bedrock.